Two lawyers at a logistics company handle a steady stream of NDAs and vendor contracts. Their view of which clauses are fine and which go to the general counsel lives in their heads and in old markups, so Claude's general reviews don't rank issues the way they would.

Claude's Legal plugin, Anthropic's pre-built bundle of legal skills and connectors, can be customized to hold those positions. After choosing Edit with Claude from the plugin's menu, they:

- connect their document store;
- share standard positions by clause type: what's acceptable, what's negotiated, and what's escalated;
- reference past redlines and their fallback clause library.

Once customized and saved, `/review-contract` flags deviations against their positions with their severity labels. `/triage-nda` screens against their defaults for term, jurisdiction, and carveouts.